**Q: In the category parts of an asset-comps map, which drugs get a paragraph and which only get a bullet?**

The asset-comps skill in anthropics/life-sciences sorts competitors into Levels 1 to 4. Each Level 1 or 2 drug gets one paragraph covering mechanism, key efficacy and safety, major limitations and, last, how it compares with the drug being analysed. There are two exceptions. The two sets of programs that share a row in the Main rivals table get one paragraph per group. Minor standard-of-care drugs get a one- or two-sentence bullet under "Other programs", as do marketed Level 3 or 4 drugs.

Level 3 and 4 programs still in development go in the Pipeline table. A category with three or more Level 2 drugs that get a paragraph also gets a comparison table.